# Experiment plan: subagent spending as effort rises on Claude Fable 5.2

**Question.** Our coding agent uses Claude Fable 5.2 to plan work and hand pieces to subagents, helpers it starts through a tool. We want to know what happens to session cost when we raise the effort level, the setting that governs how much the model thinks and how many tool calls and tokens it uses.

**Background.** Early testers got good results with Claude Fable 5.2 as planner and orchestrator for other models, and delegation can shorten work that parallelizes well. Subagents can also make up a large part of a session's cost.

**Why we measure it ourselves.** Delegation by Claude Fable 5.2 varies with the harness and the tasks. Anthropic saw it rarely start subagents on short tasks with a minimal tool, yet delegate readily in an agentic coding product whose prompts invite it.

**Procedure.**

1. Record which model the subagents use by default.
2. Run the task set at `high`, `xhigh` and `max`, logging subagent count and cost.
3. Label each subagent by purpose. Watch for self-review: in an agentic coding product at higher levels such as `xhigh` and `max`, Anthropic observed Claude Fable 5.2 using subagents to review its own work, unlike Claude Fable 5.1 on identical tasks.
4. If the count exceeds what the tasks need and our other prompts aren't the cause, draft a new tool description. It states what a subagent adds to session cost, when delegating is and isn't worthwhile, and how to brief a subagent, tailored to our requirements.
5. If over-delegation persists, expand the passage on cost and rerun.

**Reference point.** At `high` effort, Anthropic's longer cost-focused description yielded roughly half as many subagents as a shorter one. That figure covers `high` only.